The struct `SendEmailInput` describes what Claude passes to a `send_email` tool under the Claude API Go SDK's beta tool runner:

```go
type SendEmailInput struct {
    To string `json:"to" jsonschema:"required"`
}
```

Its single field carries two tags. `json:"to"` names the field `to`, and `jsonschema:"required"` marks it as required. `toolrunner.NewBetaToolFromJSONSchema` reads these tags when it generates the tool's schema automatically from the handler's input type.